**Q: I'm wiring a Claude Code routine into our pipeline. Do I have to assemble the endpoint URL by hand from an ID?**

You don't need to. When you add an API trigger to a routine (a saved prompt, repository and connector setup in Claude Code on the web), the Claude Code web UI shows the complete fire URL next to the bearer token. The URL already contains the routine's identifier.

Most integrations therefore save both values as secrets and call the endpoint directly. In GitHub Actions, for instance, you might name them `ROUTINE_FIRE_URL` and `ROUTINE_FIRE_TOKEN`. Save the token immediately, since it is shown only once. The fire endpoint is experimental and has no SDK support.